An entry of `"type": "rate_limit"` is one item in the `data` array that the Claude Rate Limits API returns from `/v1/organizations/rate_limits`, an Admin API endpoint. It describes one rate limit group through an `id`, a `group` object, a `models` field and a `limits` list of `{type, value}` pairs. Next to `data` sits `next_page`, which is `null` in Anthropic's single-page example. Here is that example cut down to one entry, with sample values:

```json
{
  "data": [
    {
      "id": "rlt_01NwFawrTvAijwqn8AjKVBPS",
      "type": "rate_limit",
      "group": {
        "type": "model_group",
        "id": "rlg_01Hq7YkP3mZ9dTwRx4cVbN2s",
        "display_name": "Claude Opus 5.5"
      },
      "models": ["claude-opus-5-5", "claude-opus-5-6"],
      "limits": [
        { "type": "requests_per_minute", "value": 4000 },
        { "type": "input_tokens_per_minute", "value": 10000000 },
        { "type": "output_tokens_per_minute", "value": 800000 }
      ]
    }
  ],
  "next_page": null
}
```